**Customer-owned storage timing** in Enterprise Frontier Safeguards (EFS, beta) involves three figures when a workspace that had no bucket starts using your Amazon S3 bucket for Sealed Safety Data:

- **10 minutes:** the change usually takes effect within this time, though it can take longer.
- **2 hours:** the most it can take for Anthropic Human Review to turn off, if the change also turns it off. Anthropic's review team might still review the workspace's data until then.
- **4 hours:** if nothing new has appeared under `slab/` or `safeguards-data/slab/` this long after the change, contact your Anthropic account team.